# Decision guide: find the bottleneck in a large Claude job

Large jobs stall for different reasons, and four Claude Platform releases from March and April 2026 each addressed a different one.

| Bottleneck | Feature | Released | How it was enabled |
|---|---|---|---|
| Input exceeds 200k tokens | 1M token context window | Out of beta March 13, 2026 | Automatic on Claude Opus 4.6 and Claude Sonnet 4.6 |
| Streaming is slow | `display` field for extended thinking | March 16, 2026 | `thinking.display: "omitted"` |
| One output is very long | 300k `max_tokens` cap | March 30, 2026 | `output-300k-2026-03-24` beta header |
| Quality on long agentic work | Advisor tool | Beta, April 9, 2026 | `advisor-tool-2026-03-01` beta header |

**Too much input.** Claude Opus 4.6 and Claude Sonnet 4.6 accepted requests over 200k tokens with no beta header and at standard pricing. The dedicated 1M rate limits were removed that same day for all supported models, so capacity planning came down to the standard account limits at any context length.

**Slow streams.** Omitting thinking content from responses made streaming faster. It was a speed option only, because billing stayed the same.

**Too much output.** The higher cap belonged to the Message Batches API and covered Claude Opus 4.6 and Claude Sonnet 4.6. Pick it for long-form content, structured data or large code generation in a single turn.

**Quality against cost.** The advisor tool paired two models. A faster executor model produced the bulk of the tokens, at executor-model rates, while a higher-intelligence advisor model supplied strategic guidance mid-generation. Long-horizon agentic workloads could get close to the quality of the advisor working alone.